**SDK on one machine, browser on another**

An agent's code runs on an application server while the browser that Claude operates lives on a different machine with separate storage. Path checks made on the server's filesystem do nothing for that browser. Such a deployment should follow the remote and hosted browser setup of the browser toolset (beta, Python and TypeScript SDKs). The classes that check paths only where the SDK process runs, and so fall short here, are `BetaLocalFilePolicy` in Python and `BetaNodeFilePolicy` in TypeScript.